A grant-discovery service usually compares five or six funding calls, and its agent splits those among helpers. Sometimes a customer uploads four hundred documents, and the developer wonders whether the same helpers are the right tool.

In Claude Managed Agents (beta), those helpers form a roster: the list of subagents that a coordinator agent may delegate to. An agent whose work splits into independent pieces should also have dynamic workflows, because a workflow run handles work with many pieces, such as hundreds of documents, better than a roster does. Two things are needed: workflows enabled in the `multiagent` block, and a `system` prompt line saying when to start a run. As Python SDK arguments to `client.beta.agents.create`:

```python
system="Delegate independent funding calls to copies of yourself. When a request needs dozens of documents read, start a workflow run that reads them in parallel and combines the findings.",
multiagent={"type": "multiagent_20261001",
            "subagents": {"type": "enabled", "predefined_agents": [{"type": "self"}]},
            "workflows": {"type": "enabled"}},
```